Chloe's logistics agent has two sets of custom tools: quick address lookups and a slow route planner. The planner kept hitting the time limit, and raising `MCP_TOOL_TIMEOUT` loosened the limit for the lookups as well. Her tools live in SDK-hosted MCP (Model Context Protocol) servers, created with `createSdkMcpServer` in the Claude Agent SDK for TypeScript. Version 0.3.248 added a per-server `timeout` for such servers:

```ts
createSdkMcpServer({ timeout })
```

The value overrides `MCP_TOOL_TIMEOUT` for that server's tool calls. Chloe upgrades to 0.3.248 or later, puts the route planner in its own SDK-hosted server with a longer `timeout`, and leaves the lookup server without one so that `MCP_TOOL_TIMEOUT` continues to govern it.